The cache integrity rule in SEP-2640, the Model Context Protocol (MCP) Skills Extension (created 2026-04-23, status Final), starts from a recommendation: hosts SHOULD cache verified skill content locally, on demand as files are read rather than in bulk. For every file served from a disk cache they MUST do one of two things. They can keep the cache where only the host can write (not the model, its scripts or tools, or other users of the machine) and never modify a cached file in place. Or they can recompute the SHA-256 digest from the cached bytes on each access. Comparing a stored digest label or modification time is not verification.